**Usage credits: habits that lower spending**

Usage credits, the pay-as-you-go balance on Claude Pro, Max, and Ultra plans, cost less with four habits. First, use the plan's included usage before credits by planning intensive work around five-hour usage windows, if the plan has a session limit. Second, open a new conversation for each new topic to keep the context window small. Third, put frequently referenced documents in project knowledge instead of uploading them again. Fourth, begin with a conservative spending cap and adjust it as needs become clear.